**Q: Why do the boxes Claude gives me for a PDF floor plan never line up when I draw them on the page?**

When you send a PDF to the Claude API, its pages are rasterized, meaning converted to pixel images, on the server at sizes you don't control. Claude's coordinates are pixel positions in the image it processes, and for that reason they can't be reliably mapped back to the page.

Rasterize the pages to images yourself and send those images in place of the PDF. You then know each image's exact width and height. Keep them within the model's limits (2576 px long edge and 4784 visual tokens for Claude 4.7 and later models, 1568 px and 1568 tokens for all others), and the coordinates will match your images directly.